Signing in through the browser is the first thing to do after installing Firecrawl's web scraping plugin for Claude Code, and it comes before using commands like `/firecrawl:crawl` or `/firecrawl:map`. According to the plugin's marketplace listing, the command that lets the user sign in to Firecrawl is this one:

```
/mcp
```